Zoom meeting events, as listed in the webhooks reference of the Zoom plugin in Anthropic's knowledge-work-plugins repository, number nine. `meeting.created` fires when a meeting is scheduled, `meeting.updated` when its settings change, and `meeting.deleted` when it is deleted. `meeting.started` and `meeting.ended` mark the meeting beginning and ending. `meeting.participant_joined` and `meeting.participant_left` report a participant joining or leaving, while `meeting.sharing_started` and `meeting.sharing_ended` report a screen share beginning or ending.